Two file reads that do not depend on each other, such as `auth.py` and `tokens.py`, can be requested in a single response. An application can encourage that in a Claude Messages API tool loop by adding the following message behind the latest tool results:

```json
{"role": "system", "clear_at": "next_user_message", "content": "First privately list what you need next; then request every item that doesn't depend on another's result in this one response."}
```

The text asks for a private list first and then one batch of independent requests. This is a turn-scoped system message (beta, header `mid-conversation-system-clear-at-2026-08-21`), delivered only until the next user message. On Claude Sonnet 5.5, send such reminders less often, as one after every tool result might be ignored.